Anthropic's guide "The AI investment firm" says that code refactors can run overnight as fleets of agents. Two conditions apply to every agent in such a fleet: it works in an isolated workspace, and it has a budget cap. The guide makes this point as part of its account of how investment firms modernize legacy systems with Claude.